The scope of permission policies in Claude Managed Agents (beta) includes custom tools along with the agent toolset and MCP toolsets. A permission policy controls which tool calls can run. Custom tools differ from the others in one respect that affects your code: your application executes them itself. The application should therefore look at the outcome of each custom tool call first, and only then run the tool. In the API, custom tools default to `always_allow`.